Claude in Slack can draw on different services depending on where a person talks to it. In one kind of conversation, the channel connections aren't used, and Claude relies on the connectors attached to the user's personal Claude account instead. The work there also runs on that user's account rather than on the organization's agent. That conversation type is the one-to-one DM (direct message) with Claude Tag.